Trend context in a marketing report comes from comparing against a prior period or year-over-year, and the level of detail depends on who reads it, whether someone wanting an executive summary or an analyst wanting a detailed view. Both of those choices are optional. Alongside them sit three further inputs: which type of report, which time period, and where the data comes from. Together these are the five inputs of the performance-report skill in Anthropic's Marketing plugin, from the knowledge-work-plugins repository.